**What a listed agent version looks like on Bedrock**

*Question:* Before I write my parser, I'd love to see what one entry looks like when I list a Managed Agents agent's versions on Amazon Bedrock. What fields show up?

*Answer:* In the example 200 response of the beta List Agent Versions endpoint (`GET /anthropic/v1/agents/{agent_id}/versions`), an item in the `data` array has nine fields:

```json
{
  "id": "agent_011CZkYpogX7uDKUyvBTophP",
  "archived_at": null,
  "created_at": "2026-03-15T10:00:00Z",
  "model": {
    "id": "us.anthropic.claude-sonnet-5-5"
  },
  "name": "My First Agent",
  "resource_arn": null,
  "type": "agent",
  "updated_at": "2026-03-15T10:00:00Z",
  "version": 1
}
```

Here `type` is the string `"agent"`, `version` is a number, and `id` is an agent ID such as `agent_011CZkYpogX7uDKUyvBTophP`.